Halfway through explaining the background for a technical spec, a robotics researcher refers to an internal project by its code name without saying what it is. Her workspace tools are connected, so details might be found there. Anthropic's doc-coauthoring skill, a set of instructions for Claude in the anthropics/skills GitHub repository, says what should happen at this moment in Context Gathering, the stage in which the user supplies background.

When a user mentions entities or projects that are unknown, the skill gives Claude two steps. It asks whether connected tools should be searched to learn more, and it waits for the user's confirmation before searching. The researcher therefore decides: if she confirms, the search goes ahead, and until she does, the skill has Claude hold off.